**Custom content documents: what comes back?**

*Claude API, C#. Citation type and properties for a custom content document, please.*

The type is `CitationContentBlockLocation`. Custom content documents are cited by block index, so the class exposes `StartBlockIndex` and `EndBlockIndex`, plus `CitedText` with the quoted text. That differs from plain text documents, which use character indices, and from PDFs, which use page numbers. With the Claude API C# SDK you reach it by matching on the `.Value` of each `TextCitation` in a response `TextBlock`, here named `text`:

```csharp
foreach (var citation in text.Citations ?? [])
{
    switch (citation.Value)
    {
        case CitationContentBlockLocation b:
            Console.WriteLine($"{b.CitedText} (blocks {b.StartBlockIndex}-{b.EndBlockIndex})");
            break;
    }
}
```

The matching accessor method is `TryPickCitationContentBlockLocation`, with `Citation` in the singular.